Pop-up shops booked through a retail space marketplace usually occupy part of a store that someone else leases. The marketplace's developer wants Claude to summarize each sublease agreement for the operations staff, yet the only fields on the whiteboard are rent and dates.

Six example categories make a fuller starting point for what Claude should extract from a sublease:

- Parties involved: sublessor, sublessee and original lessor.
- Property details: address, description and permitted use.
- Term and rent: start date, end date, monthly rent and security deposit.
- Responsibilities: utilities, maintenance and repairs.
- Consent and notices: landlord's consent and notice requirements.
- Special provisions: furniture, parking and subletting restrictions.

The whiteboard covered only part of the third. Permitted use and landlord's consent matter just as much to a shop opening for six weeks. Naming the categories gives Claude the clear direction it needs, since no single summary of a document is the correct one.